**Are the charts in Claude's smart reports static, or can I dig into what's behind a number?**

All of the charts are interactive. In a smart report on Claude Enterprise, Claude groups sessions into workstreams, and clicking one opens the sessions it contains, ranked by cost. Each session comes with a one-paragraph summary, the product that was used, the date, and the output type. There is an exception for sensitive material: sessions that Claude identifies as involving restricted topics are used only in aggregate and have no summary. Personal conversations go further, with no individual sessions or names included.